**Filing one ticket per unique error without flooding the context**

Finding the past hour's error logs and filing a ticket per unique error would push thousands of entries into the model's context if each Model Context Protocol (MCP) tool were called directly. One sandboxed TypeScript script avoids that. Using host-generated functions, it fetches the logs:

```typescript
const logs = await logging_getLogs({
  level: "error",
  since: Date.now() - 3600000,
});
```

It then deduplicates entries by message in a `Map`, runs `await ticketing_createIssue({ title, body, priority: "high" })` for each unique error, and finishes with one `console.log` summary line. Writing such a script is the model's job in step 2 of programmatic tool calling.